**Bot Endpoint URL in production**

The Bot Endpoint URL is the Zoom Marketplace setting that holds the webhook address of a Zoom Team Chat bot, and it has to be updated to the production URL when the bot is deployed. The chatbot setup example in the partner-built Zoom plugin (Anthropic's knowledge-work-plugins repository) states this as one of three deployment requirements. The other two concern the address itself: it must be an HTTPS endpoint, which the example marks as required for production, and it must be publicly accessible.